Teams running Managed Agents on Amazon Bedrock don't reuse the general Managed Agents resource types of the beta Anthropic Terraform provider. With `platform = "bedrock"` in the provider block, the configuration sticks to a dedicated set whose names carry `bedrock`. An agent is declared with `anthropic_beta_bedrock_agent`, a memory store with `anthropic_beta_bedrock_memory_store`, and an individual memory with `anthropic_beta_bedrock_memory`.